A developer at a warehouse robotics firm can't get a workspace to save with the firm's Amazon S3 bucket. The Claude Console error mentions that Anthropic Human Review has to be off, and the **Enterprise Frontier Safeguards** card reads **Ineligible**.

For customer-owned storage in Enterprise Frontier Safeguards (EFS, in beta), this error has three paths:

* **The organization lacks Anthropic's approval to turn off Anthropic Human Review.** An Organization Admin accepts the terms. If the terms aren't offered, ask the Anthropic account team.
* **The organization's policy requires Anthropic Human Review.** Ask an admin to change the policy. Under such a policy, the card might show **Ineligible**.
* **Neither is true.** Reload the page and save again, and contact the account team if the error returns.

The **Ineligible** label suggests the second case, so he asks an admin to look at the policy.